The usage and cost reports in the Anthropic TypeScript SDK were extended in two December 2026 releases. Version 1.21.0, dated 2026-12-14, added chat and session tags to the reports and put Claude Meetings in their product filter. Version 1.23.0, dated 2026-12-18, added Claude Science to that same product filter.